**Dreaming in Claude Managed Agents: how an agent's memory gets reorganized**

An agent built on Claude Managed Agents can keep saved memory in a memory store, and it also leaves behind a history of past sessions. Dreaming is a feature that reads the two together. Anthropic's Claude changelog announced it on May 6, 2026, as a research preview for API accounts, describing it as a way for developers to build agents that improve themselves.

Dreaming is an extension of memory. It takes an agent's past sessions and reviews them alongside the memory store, looking for patterns. Its output is a reorganized version of that memory.

Two kinds of cleanup happen in the reorganization. Where the store holds duplicate entries, dreaming merges them. Where an entry has gone stale, dreaming replaces it. The changelog summarizes this as removing duplicates and outdated notes.

The second contribution comes from looking across sessions. Some patterns cannot be seen from inside a single session, and dreaming surfaces them. The changelog gives two examples: recurring mistakes, and preferences shared across a team. A mistake only shows itself as recurring once several sessions are compared, and a review of past sessions supplies that comparison.

Taken together, the inputs are past sessions and the existing memory store, and the result is a memory with duplicates merged, stale entries replaced, and cross-session patterns brought to light. The changelog entry's heading states the purpose this way: "Dreaming helps Managed Agents learn from past sessions."